Frequent remarks about something said wrongly a few messages back can be undesirable in a user-facing product, and Claude Opus 5 makes them more often than earlier models. A prompt can draw the line by consequence: "Only correct an earlier statement when the error would change the user's code, conclusions, or decisions. State corrections plainly and briefly, then continue the task." It should also say that slips with no effect on the user are to be fixed without mention. The behavior being limited here is called correction narration.